After an afternoon of tweaking his setup, Felix finds that Claude Code misbehaves on every launch. He can't tell which change caused it, and he has started renaming configuration files one at a time to find the culprit.

Claude Code has a safe mode meant for troubleshooting a broken configuration. Setting the environment variable `CLAUDE_CODE_SAFE_MODE` to `1` starts it that way. Felix works in Windows PowerShell, so he runs:

```powershell
$env:CLAUDE_CODE_SAFE_MODE = "1"
claude
```

Because he set it in the shell, it lasts only for that terminal session. Two details matter. If he launches Claude Code with `--bg`, he passes the `--safe-mode` flag instead of using the variable. And safe mode does not switch everything off: some managed configuration stays on.